**Q: I've always worked out daily sales as units sold divided by days in the period. An item sold 12 units in 28 days, so that's 0.43 a day, even if the shelf was empty for a while. Anthropic's inventory-planner skill does the same, right?**

No. The inventory-planner skill in Anthropic's small-business plugin tells Claude to compute velocity (units sold per day) over only the days the item was actually in stock. Out-of-stock days count as suppressed demand rather than slow sales. Its illustrative example uses your numbers, with the shelf empty for 20 of the 28 days:

```
Merv 11 filter: 12 units in the 8 days it was actually in stock = 1.5/day.
Out of stock 20 of the last 28 days — that is suppressed demand, not slow sales.
Planning on 1.5/day.
```

The 0.43 figure appears in the bad example, which labels the filter a slow mover and skips the reorder.